Emeka, a student building his first Model Context Protocol (MCP) server for a geography quiz, wants the connected client to put a simple question to an LLM. He needs a complete message to model his code on.

That message is an MCP `sampling/createMessage` request. A basic one looks like this:

```json
{
  "method": "sampling/createMessage",
  "params": {
    "messages": [
      {
        "role": "user",
        "content": { "type": "text", "text": "What is the capital of France?" }
      }
    ],
    "modelPreferences": {
      "hints": [{ "name": "claude-3-sonnet" }],
      "intelligencePriority": 0.8,
      "speedPriority": 0.5
    },
    "systemPrompt": "You are a helpful assistant.",
    "maxTokens": 100
  }
}
```

Only `messages` and `maxTokens` are required in `params`. The client MAY ignore `modelPreferences`, MAY modify or omit `systemPrompt`, and MAY sample fewer than 100 tokens. Emeka should note that sampling is deprecated as of protocol version 2026-07-28 (SEP-2577), remaining specified for at least twelve months.